Nested objects follow the same rule as the outer one in Claude structured outputs (JSON outputs and strict tool use). A shipment that contains a destination therefore closes both levels:

```json
{
  "type": "object",
  "properties": {
    "destination": {
      "type": "object",
      "properties": { "city": { "type": "string" } },
      "required": ["city"],
      "additionalProperties": false
    }
  },
  "required": ["destination"],
  "additionalProperties": false
}
```

Mandatory fields go in `required`, a supported keyword. The line that closes each object is `additionalProperties`, and giving it a value other than `false` returns a 400 error. Claude 5.5 and earlier models have some differing rules and limits.